A new hire at a museum audio-guide company is asked to write the runbook for changing which networks may reach Claude. She wants to know the order of operations before she writes any code.

The Claude Admin API manages the organization's IP allowlist (beta, header `anthropic-beta: admin-ip-allowlist-2026-10-22`) in three steps:

1. Read the list with `GET /v1/organizations/ip_allowlist` and keep its `ip_ranges_version`.
2. Send `POST /v1/organizations/ip_allowlist` with every range that the list should hold, plus that version. Ranges left out are removed.
3. Wait for the change to apply, which can take up to 15 minutes and longer for some Claude Enterprise connections. Watch applications for 403 responses and add any missed address.

Her runbook needs one exception. Replacing a range that is currently in use follows a separate procedure for moving traffic to a new range instead of these steps.